**Our report-generation tool sits in a job queue and sometimes needs several minutes. With programmatic tool calling we keep hitting container expiration trouble. Fixes?**

Shorten the time between the call and your answer. With programmatic tool calling, Claude's code runs in a code execution container (`code_execution_20260120` or later) and waits for your application to return each tool result. That wait ends after about 4 minutes, so a report that lingers in a queue can miss it.

Respond to every programmatic tool call as soon as you can, and consider implementing faster tool execution so the report finishes within that wait. Avoid planning around the `expires_at` timestamp on the paused response, because it falls after the call has already timed out.